`vault_ids` is the parameter of `client.beta.sessions.create` that attaches one or more vaults to a Claude Managed Agents session. A vault stores credentials, including those for the MCP (Model Context Protocol) server URLs that the agent declares. Authentication goes there and stays out of the agent's `mcp_servers` array. This TypeScript beta example assumes the agent, environment and vault already exist.

```typescript
const session = await client.beta.sessions.create({
  agent: agent.id,
  environment_id: environment.id,
  async_tools: { type: "enabled" },
  vault_ids: [vault.id],
});
```